Keeping data ephemeral and jurisdiction-locked for EU and US requirements called for infrastructure control, and the legal technology company Wordsmith obtained it through an AWS Bedrock integration. Anthropic's case study lists three things the integration supplied: ephemeral data handling, jurisdiction locking and scalability across regions. The model at the core of Wordsmith's drafting engine is Claude, adopted once the company's model-agnostic evaluation framework had "lit up green" across the board.